The `/seo-audit` skill in Anthropic's marketing plugin requires four pieces of information for each item in its prioritized action plan. Every action item states what to do in specific and concrete terms, its expected impact (high, medium or low), an effort estimate, and its dependencies, if any. This applies to items in both of the plan's categories, Quick Wins and Strategic Investments.